**Q: I assumed `[Description]` only goes on the tool method in the C# MCP SDK. Is there a way to document individual arguments too?**

Yes, the same attribute works on parameters. In the C# Model Context Protocol (MCP) SDK, place `[Description]` directly in front of the parameter's type. The weather quickstart's `GetAlerts` tool uses it at both levels:

```csharp
[McpServerTool, Description("Get weather alerts for a US state code.")]
public static async Task<string> GetAlerts(
    HttpClient client,
    [Description("The US state code to get alerts for.")] string state)
```

The first description explains the tool as a whole, and the second explains `state`. The `HttpClient client` parameter carries no description in this example. The method sits in a class marked `[McpServerToolType]`, in a file importing `System.ComponentModel` and `ModelContextProtocol.Server`.